Public projects is a setting under Organization settings > Data and privacy in Claude. On both Team and Enterprise plans, project sharing and public projects are allowed by default, which means a staff member can make a project visible to everyone in the organization. That default is fine for most organizations. Anthropic's guidance for nonprofits is to turn Public projects off if teams handle confidential casework.